**Does the trailing slash matter in `git.allowed_push_refs`? I wrote `refs/heads/agent` hoping to allow `agent/fix-login` and friends.**

It matters. On a self-hosted Claude Managed Agents server, `git.allowed_push_refs` lists the branches that agents can push to, and every entry sits under `refs/heads/`. Your entry has no final `/`, so it allows exactly one branch, `agent`. Write `refs/heads/agent/` to allow every branch under it, including `agent/fix-login`. Two kinds of push stay refused no matter what the list holds: one that deletes a branch, and one that changes anything other than a branch, such as a tag.